# How to build a tool registry from several MCP servers

An AI application that uses the Model Context Protocol (MCP) is called a host, and it holds one MCP client for each server that it connects to. For the language model to know which actions are open to it, the host gathers the tools from all connected servers into one unified tool registry. These steps apply to protocol version `2026-07-28`.

1. **Start with an empty collection.** It will hold the tools from every server.
2. **Ask each server for its tools.** The protocol method for this is `tools/list`. It takes no required parameters apart from the standard `_meta` fields that every MCP request carries, and it accepts an optional `cursor` for pagination.
3. **Merge the results.** Add the tools from each response to the collection.
4. **Give the model access.** Register the combined list with the conversation, so that the model can generate suitable tool calls as the conversation goes on.

The following pseudo-code follows MCP Python SDK patterns. The `app` and `conversation` objects stand for parts of your own application.

```python
# Pseudo-code using MCP Python SDK patterns
available_tools = []
for client in app.mcp_clients():
    tools_response = await client.list_tools()
    available_tools.extend(tools_response.tools)
conversation.register_available_tools(available_tools)
```

Each pass through the loop awaits `client.list_tools()` for one server and extends `available_tools` with `tools_response.tools`. The final line runs once, after all clients have been queried.

This approach loads every tool from every server upfront. A client that federates many servers has another option, progressive tool discovery, which it can use in place of loading the whole set at the start.